API credits for Max, Ultra, and Team plans are a monthly allowance of Claude API credits included with those three Claude plans. A person who has one of the plans claims the credits and can use them to get started with the Claude API. Claiming them is an alternative to buying credits on the Claude Console's Billing page, where the minimum purchase is $5 USD.